**Do I file an MCP spec proposal as a GitHub issue?**

No. A Specification Enhancement Proposal (SEP) for the Model Context Protocol is a pull request to the `seps/` directory, not an issue.

GitHub Issues in the modelcontextprotocol/modelcontextprotocol repository have a narrower job. They are for reproducible bugs, scoped documentation tasks, and CI and release tasks, and you file them through the issue forms. If what you have is still an idea, a feature request or a question, it doesn't belong in Issues either; those start on the MCP Contributor Discord. Vulnerabilities go through security advisories and are never posted in a public channel.